`/managed/settings` is a Claude apps gateway path that a proxy in front of the gateway should not answer with its own 404. When a proxy does that, Claude Desktop's Code tab starts without the Claude Code settings under the policy's `code` key. This holds even on a machine meeting all four conditions for applying them: a `desktop` key in the policy, Claude Desktop 2.9939.2 or later, managed settings that name the gateway, and HTTPS on a private network.